Adaptive thinking is a mode in which a Claude model decides for itself how much to think. Claude Fable 5.1 has no other thinking mode, and adaptive thinking is always on for it. A developer influences the depth through the `effort` parameter, whose default for this model on the Claude API is `high`. Extended thinking, the manual mode set with `budget_tokens`, is a feature of earlier models.